A marketer who wants to ask Claude in natural language about channel contributions, spend anomalies or saved plans can do so through a connector in the Claude marketplace. The same route covers saturation, causal attribution, geo experiments, data-source health, and creative and tactic spend. All of these questions go to the user's own marketing measurement workspace, and the connector that joins Claude to that workspace is Lifesight's.